An esports league's engineer bumped a version number in the chart values, ran the usual upgrade, and found the connection credential for the match-stats server unchanged.

One flag was missing. The league runs an MCP tunnel on Claude Platform (research preview), installed with the Anthropic Helm chart using programmatic access. The tunnel token is handled by the chart's setup component, and `helm upgrade` re-runs that component only when forced. Rotation therefore takes two things together: a higher `tunnel.tokenVersion` in `values.yaml`, and `--set setup.force=true` on the command.

```bash
helm upgrade mcp-tunnel \
  oci://us-docker.pkg.dev/anthropic-public-registry/charts/mcp-tunnel \
  --version 2.1.0 \
  -n mcp-tunnel \
  -f values.yaml \
  --set setup.force=true
```

The engineer's checklist also had a line about revoking the old API token afterward. It can be deleted, because the setup component authenticates with Workload Identity Federation and holds no API token to revoke.